**A WSL setting that has no effect in Claude Desktop**

An administrator who tries to control WSL (Windows Subsystem for Linux) sessions from the Admin Console, a bootstrap server or a local configuration file will find that Claude Desktop disregards the value. The setting has to be deployed in an MDM (device management) profile, which is the only place the app looks for it. The key is the boolean `disableWslSessions`, and this restriction was spelled out in the v4.23118.0 release notes of 2026-11-05.